A personal access token with the `api` scope is what GitLab users create when Claude Code asks for a token to open a merge request. On gitlab.com, bitbucket.org, and Azure DevOps, the request comes in one of two forms. A sign-in dialog has its own steps to complete. Printed instructions are carried out in a second terminal, and once Claude has finished its review, you retype the identical `/ship` command.